**Q: Apart from credentials, what does a Claude Tag admin actually get to configure?**

Four further things are defined by admins in Claude Tag, Anthropic's product that puts Claude in shared team channels:

- **Repository access** determines which repos Claude can read and write to.
- **Connectors** are the tools and API keys Claude uses to do its job.
- **Skills and plugins** are folders of instructions, scripts and resources that Claude loads dynamically to improve its performance on specialized tasks.
- **Standing instructions** supply custom instructions and context for each channel.

These settings sit alongside credentials in agent identity, the access model in which Claude works under its own admin-provisioned accounts instead of a user's.